After installing the partner-built Zoom plugin from Anthropic's `knowledge-work-plugins` repository, a mobile developer reads the README's table of slash workflows, such as `/start` and `/debug-zoom`. She wonders whether the Android video guidance is something she calls up by name in the same way.

The frontmatter (the metadata block at the top of `SKILL.md`) of the `zoom-video-sdk-android` skill answers her. The skill is marked as not invocable by the user, and it lists four trigger phrases:

```yaml
name: zoom-video-sdk-android
user-invocable: false
triggers:
  - "video sdk android"
  - "zoom video android"
  - "android custom video"
  - "android video session"
```

All four phrases contain the words "android" and "video", which matches the skill's subject: the Zoom Video SDK for Android native apps with custom real-time video sessions.